**Denying an approval from a Claude Code hook**

Refusing a permission request from inside a hook takes a specific output: `hookSpecificOutput.decision.behavior` set to `"deny"`, returned by a command hook, which is a user-defined shell command that Claude Code runs. An LLM-evaluated prompt hook is the wrong tool for this, because its `ok: false` response leaves the request undenied. The event where this rule holds is `PermissionRequest`.